**Q: I copied the `sec-default` mod out of the anthropics/claude-code repository to load it from my own folder. Anything to change first?**

Delete its first four hooks: `state.set`, `turn.step`, `tool.run` and `!ui.resolve`. In the copy built into Claude Code, those hooks stay absent until the engine reports that a mod the organization requires has stopped running, and then they refuse new work. Under any other name they stop nothing, and they never read as absent. Leaving them in has two effects: nearly every event, each model request included, passes through your copy, and other plugins' `$.vcs.diff` gives no patches.